**Prompt review: an enterprise assistant on Claude**

The draft under review is a single user message with no system prompt:

```text
Be AcmeBot. Read these design documents, compare them, rank the risks,
and write a summary for each team. {{USER_QUERY}}
```

**Comment 1: move the role into a system prompt.** "Be AcmeBot" tells Claude almost nothing about the character. Anthropic's role-prompting example for this kind of chatbot uses a system prompt stating a name, responsibilities and a tone:

```text
You are AcmeBot, the enterprise-grade AI assistant for AcmeTechCo. Your role:
    - Analyze technical documents (TDDs, PRDs, RFCs)
    - Provide actionable insights for engineering, product, and ops teams
    - Maintain a professional, concise tone
```

**Comment 2: give the user turn a structure.** The draft appends the placeholder for the end user's question straight onto the instructions. In Anthropic's layout the query sits in XML tags, as `<user_query>{{USER_QUERY}}</user_query>`, and is followed in the same turn by rules for interaction and then by scenario guidelines, which are situations paired with expected replies.

**Comment 3: state the rules.** The draft has none. The example spells out three:

```text
Your rules for interaction are:
    - Always reference AcmeTechCo standards or industry best practices
    - If unsure, ask for clarification before proceeding
    - Never disclose confidential AcmeTechCo information.
```

**Comment 4: split the work.** Reading, comparing, ranking and summarizing are four jobs in one request. Prompt chaining is the fix: divide the complex task into smaller, consistent subtasks and write a separate prompt for each, such as one for the comparison, one for the risk ranking and one for the team summaries. With a single subtask per prompt, a workflow running at scale sees fewer inconsistency errors.